**Where do I put the API key for the Claude Security plugin, and how do I choose its model?**

For a scan in your Claude Code session, there is no key to enter. The Claude Security plugin makes no model calls of its own, so a session scan needs no separate API key or provider setting.

The model comes from your session. The agents that hunt for vulnerabilities, verify findings, and write and review patches all run on the session's model. To use a different one, switch before you start the scan:

```text
/model
```

A few supporting steps are the exception, because they use the `sonnet` alias rather than the session's model.